**How do I make sure a vaulted key in Claude Managed Agents only ever goes to the one API it belongs to?**

Set the credential's own `networking` to `limited` and name the exact hosts the key is for. In Managed Agents (beta), responses reach the sandbox unredacted, so steer clear of wildcards, shared-hosting domains, and hosts that echo request headers.

Two details matter. With `unrestricted` on the credential, the real secret is swapped into requests to any host the environment lets the sandbox reach. And listing a host on the credential does not open it: the environment must allow that host too, which in a `limited` environment means adding it to `allowed_hosts`. C# and Go spell the setting `Networking`.